**The `caller` field of a browser tool-use block**

`caller` is a field on browser tool-use blocks in the Claude Messages API, such as `BrowserReadPageToolUseBlock` and `BrowserScreenshotToolUseBlock`. Its type is `ToolUseCaller`. The field states which party invoked the tool call, and there are two possibilities: the model made the call directly, or a server tool made it on the model's behalf.

```
caller: ToolUseCaller
```